An event photographer keeps pictures for LinkedIn in several places. Some are online at a web address, some are fresh files on her computer, and some she uploaded to Taplio months ago. She is checking whether Claude can work with all three through Taplio.

Five media tools come with the Taplio plugin for Claude:

- `attach_media_from_url`
- `create_media_upload_url`
- `upload_media`
- `list_media`
- `pick_media`

Going by the names, the first concerns media at a URL, the next two concern uploads, and the last two concern listing and picking media. Taplio describes what she would see in the conversation: Claude opens a panel showing the library she has already built, or a drop zone for a new file, and the media lands straight on the draft. According to Taplio, both images and video can be attached.